Presenting scientific knowledge as a set of settled facts works against the epistemic goal of the standards. For that reason, a strong high school science lesson is open about what is still genuinely unknown, where the data is limited and where models break down. This argument, and the requirement that "scientific uncertainty is explicit," appear among the grades 9–12 non-negotiables in the science reference file of Anthropic's `k12-lesson-plan-creation` skill.